**The prompt to update a model pin in Claude Code on Amazon Bedrock**

A prompt offering to update your pinned model appears when Claude Code launches on Amazon Bedrock and two conditions hold: the pin names an older version, and your account can invoke the newer one with a matching prefix. A pin beginning with `eu.`, for instance, needs the newer version under `eu.` as well. If you agree, Claude Code saves the new ID in the user settings file and then restarts. The prompt comes from the startup model checks, which skip certain pins such as application inference profile ARNs.